A team that wants a single model choice to hold on Microsoft Foundry (hosted on Azure), Claude Platform on AWS, and Amazon Bedrock (bedrock-runtime) has seven candidates for web tasks. Claude Haiku 5.5 is one. Claude Sonnet 5, Claude Sonnet 5.5, and Claude Sonnet 5.6 add three, and Claude Opus 4.8, Claude Opus 5, and Claude Opus 5.5 complete the set. Each is listed on all three platforms for the browser use tool, the Messages API toolset that lets Claude navigate and interact with pages in the team's own browser.